A logistics company runs its freight quoting desk on Claude Enterprise. Staff upload rate sheets all day, and the security engineer, whose server already screens prompts, wants it to look at those uploads too.

File checks fit this goal. They are a beta part of Inference hooks, a feature available only to Claude Enterprise organizations that holds selected items for an allow or deny verdict from the organization's AI security server before Claude processes them. Prompts and tool calls are checked by default. File checks, in beta, cover uploaded files and their Microsoft Purview sensitivity labels (MIP labels).

An Owner or Primary owner handles configuration, which includes a **Turn on file checks (beta)** step. If **Send file content** is on, the server should accept the full request size. Otherwise, lower **Largest file size (MB)**, because an HTTP `413` counts as a failure toward the circuit breaker that stops enforcement.